Anthropic's guide "Scaling agentic coding across your organization" tasks pilot users, the first developers to adopt Claude Code, with identifying repetitive coding workflows that Claude Code can automate. They do this by engaging with development teams, DevOps engineers and technical leads across the organization to understand their pain points. The guide's examples are boilerplate code generation, test suite creation, documentation updates, code refactoring tasks, API client generation, dependency updates and routine bug fixes that consume significant developer time.